People who use 1Password often have a public key configured as their SSH identity file, and that made Code's SSH connections fail in Claude Desktop. The fix arrived on 2026-08-25 in v1.37937.0. With that version, a session that was reconnecting to its SSH host also became able to prompt for a password or one-time code when required.